**Company profiles in Harmonic for Claude**

Harmonic's listing in the Claude marketplace offers what it calls detailed company profiles. It names four kinds of information in them: funding, location, founders and network connections. The profiles are part of the listing's broader purpose, which is searching, enriching and researching startups and companies with Harmonic's proprietary data once Harmonic has been added to Claude.